Aisha builds an internal bot for her finance team. It sends Claude only table and column definitions, and she suspects that seeing real values would help with things like date formats. The Claude Cookbook guide "Text to SQL with Claude" (September 23, 2024) suggests data samples: include a few rows of actual data for each relevant table in the prompt, in addition to the schema. More information about the data's structure and content can help Claude generate better queries.

The guide's example wraps the rows in `<data_sample>` tags, with a header row of column names and pipe-separated values:

```
<data_sample>
Sample data for employees table:
id | name | age | department_id | salary | hire_date
1 | John Doe | 35 | 2 | 75000.0 | 2020-01-15
2 | Jane Smith | 28 | 3 | 65000.0 | 2021-03-01
</data_sample>
```

Aisha adds a block like this for each table that is relevant to the question.